**Finding the calls that Claude's JavaScript made in a trace**

Suppose Claude writes one piece of JavaScript in Claude Code's experimental Code Mode, and that code runs a search, an edit and a test command. To locate those three calls in an OpenTelemetry trace, first find the call to `REPL`, the tool that executed the code, and then look under its `claude_code.tool.execution` span. They use no special span types: they have the same ones as calls Claude requests directly. This applies on Claude Code v2.1.333 or later.